# On-call reference: schema compilation failures on the Claude API

Compilation is the work the Claude API does on the JSON schemas used by structured outputs. Use this card to match a failure to its cause and response. Some rules and limits differ on Claude 5.5 and earlier models.

| Signal | Meaning | Response |
| --- | --- | --- |
| 400 with `Schema is too complex for compilation.` | The request went over internal limits on compiled size. Its schemas, taken together, are more complex than can be efficiently compiled. | Reduce schema complexity. |
| Compilation timeout of 180 seconds | This is the final limit. A schema that passes the explicit check but compiles to a very large result might reach it. | Reduce schema complexity. |
| 429 `rate_limit_error`, code `schema_compilation_rate_limit_exceeded` | The organization has spent its share of compile time, for example by sending many different schemas. | Retry later, or send fewer different schemas. |
| 529 `overloaded_error` | The API is busy compiling schemas. | Retry later. |

The 429 and 529 rows apply to requests that carry a JSON output schema, and both errors come back before Claude runs.

**Notes for triage**

- A schema that compiled successfully earlier is not exempt from the 429. Once the organization's share is used up, that schema can get the error too.
- On Amazon Bedrock and on Claude Models on Google Cloud (Google managed), the exhausted-share case returns a 529 error in place of the 429. A 529 on those platforms can therefore have either cause.
- Requests inside a batch are handled differently. When one of them hits the 429 or the 529, the API retries it until the batch expires.